Some teams at a logistics company use Claude Code inside another vendor's platform instead of running it directly. The administrator notices that model settings he deployed centrally are being overridden there, and he wonders whether his list of permitted models has been bypassed too.

The behavior comes from `CLAUDE_CODE_PROVIDER_MANAGED_BY_HOST`. On a platform that embeds Claude Code and sets this variable, the host's model configuration takes precedence over managed model settings. The allowlist is treated differently: a managed `availableModels` list, which limits the models users can select, stays in force unless the host supplies its own. If the embedding platform provides no allowlist, his list still governs selection there. If it does provide one, his managed list no longer holds on that platform, so he should check whether the vendor supplies one.